**SEP-1613 migration from draft-07**

SEP-1613 (created 2025-10-06) made JSON Schema 2020-12 the default in the Model Context Protocol (MCP) and notes that schemas assuming draft-07 may need migration. Uses of `dependencies` move to `dependentSchemas` plus `dependentRequired`, and positional array validation moves to `prefixItems`. The suggested strategy has two steps. During the transition, declare draft-07 explicitly in the schema:

```json
{ "$schema": "http://json-schema.org/draft-07/schema#" }
```

Afterwards, update the schema to 2020-12 features.